**Inspecting self-hosted environments in Claude Code**

When some runners in a self-hosted environment are too old for a model, an admin finds a warning in the environment's admin details in Claude Code on the web; it names that model and the lowest Claude Code version required. To learn which environment and machine a session uses, run `/status`, which gives names and copyable IDs. These arrived on December 1, 2026, in version 2.1.334, along with an orchestrator option for the self-hosted runner's health and metrics pages:

```
--health-host 127.0.0.1
```